# Incident review (hypothetical): a sync job that emptied its own queue

**System.** A nightly job reads session transcripts and project files through the Claude Compliance API. It keeps a queue of IDs and dropped any ID that returned HTTP 404.

**What happened.** One run discarded three groups of IDs whose content had not been deleted.

*Local sessions*, which run on users' machines. Each call returned `Local sessions are not available.`, and so did the list call. The Compliance API gives this answer whatever the session ID, for as long as the local session endpoints are unavailable to the parent organization. The condition can be temporary, so the queued IDs should have been kept.

*One remote session*, which runs in the cloud. Its state was `pending`: it was still being provisioned and had no transcript to return. The messages endpoint answers 404 for such a session until it starts.

*Files in the new projects experience.* The job had stored their IDs, and the files were saved again afterward. An ID that predates a file's latest save usually yields a 404 although the file remains.

**Root cause.** The job treated the status code alone as evidence of deletion.

**Corrective action.** The job now checks a 404 against the known exceptions before it drops an ID. They are the local session unavailability message, a `pending` remote session's messages endpoint, any file or project in the new projects experience, and a message consisting only of `Not found`. If any of them applies, the ID stays queued.